**Automatic retry in Claude Code behind an LLM gateway**

Claude Code's automatic retry is a recovery step for requests sent through an LLM gateway to an upstream, the model provider that the gateway forwards to. When the upstream rejects certain capabilities, Claude Code can resend the request on its own with the rejected part removed or changed. Covered rejections include the `thinking.type` value, mid-conversation system messages, thinking signatures, the advisor tool, `output_config.effort` and `context_management`. Some of these retries need a minimum Claude Code version, and not every rejection is recovered: a rejected `strict` tool field still reaches the developer as a `400`.